A junior infrastructure engineer at a nonprofit is asked to print an identifier next to the origin of each Claude Tag setting. For channels and workspaces she finds one, but for the two kinds of default she keeps searching and finds no field to print.

There is none listed. In the Anthropic Terraform provider (public beta), the `anthropic_beta_claude_tag_slack_workspaces` data source names the settings level behind each setting in `sources`. Under `items.sources.enabled` and `items.sources.environment_id`, the nested schemas for `default` and `slack_default` list no attributes of their own.

The other four levels do carry identifiers: `slack_channel` and `slack_parent_channel` hold `slack_channel_id`, `slack_workspace` holds `slack_workspace_id`, and `slack_grid_channel` holds a `slack` attribute. For `default` and `slack_default`, the level's name is all that her report can show.